**Update External Key: where does the key ID go, and are there headers?**

*Updating an external key via the Claude API. ID in the body or the URL? Length limit? Version header?*

The ID goes in the URL. Update External Key is `POST /v1/organizations/external_keys/{external_key_id}`, and `external_key_id` is a path parameter: a string holding the ID of the External Key (the organization's CMEK key config), with a maximum length of 2048. An example ID is `ekey_01SDCCSbTxrXDpWc1phhtcfK`.

The endpoint also accepts an `anthropic-version` header, a string that is optional here. A request that sets it looks like this:

```bash
curl https://api.anthropic.com/v1/organizations/external_keys/$EXTERNAL_KEY_ID \
    -H 'Content-Type: application/json' \
    -H 'anthropic-version: 2026-10-21' \
    -H "Authorization: Bearer $ANTHROPIC_API_KEY" \
    -d '{}'
```